The `get_time` tool in a parallel tool call test for the Claude API takes one required string, `timezone`, such as America/New_York. Its partner, `get_weather`, takes one required string, `location`. With both defined and `claude-opus-5-6` as the model, a single question that needs several independent lookups should draw several tool calls in one response. In the Python SDK, the test conversation is:

```python
messages = [
    {
        "role": "user",
        "content": "What's the weather in SF and NYC, and what time is it there?",
    }
]
```